**`includeGitInstructions` and `CLAUDE_CODE_DISABLE_GIT_INSTRUCTIONS`**

`includeGitInstructions` is a Claude Code setting, added in version 2.1.69, that is used to remove the built-in commit and PR (pull request) workflow instructions from Claude's system prompt. The same release added an environment variable for this purpose, `CLAUDE_CODE_DISABLE_GIT_INSTRUCTIONS`, so the instructions can be removed through either a setting or the environment.